Code Review, the Claude Code feature that assigns a team of agents to check pull requests (PRs) for bugs, runs on nearly every PR at Anthropic. The company reported in March 2026 that 16% of its PRs got substantive review comments before Code Review, and that 54% did with the feature in use.